**I've been assuming that the Windsor.ai plugin can edit things on every platform it reads from. Before I plan a workflow around that, is it true?**

Not for every platform. According to its Claude marketplace listing, the Windsor.ai Ads and Marketing Data plugin does more than analyze data: after naming platforms such as Google Ads, Shopify and HubSpot and the rest of Windsor.ai's 350+ sources, the listing says you can "make changes on many of them". The word used is "many", not "all". So the plugin is not read-only, but you should not assume that any particular connected platform accepts changes simply because the plugin can analyze its data.